**How do I check the flags for one specific `ant` command?**

*I know I want `messages create`, but I can't remember the flag names. Is opening the API reference the only option?*

The terminal can tell you. Append `--help` to any subcommand of `ant`, the Claude API's command-line tool, and it shows that subcommand's flags and parameters:

```bash
ant messages create --help
ant beta:agents create --help
```

This works for every subcommand, including those for beta resources under the `beta:` prefix. The position of the flag decides what you get: plain `ant --help` lists the available resources, while `--help` after a resource and action describes the options for that one command.